Nevis, the Claude-powered wealth management platform, was founded by Mark Swan (CEO), Philipp Burda (CPO) and Ivan Chalov (COO). All three were formerly executives at Revolut. Burda led AI initiatives there and observed the potential for large language models to automate middle- and back-office operations in financial services. They left Revolut to build Nevis around the belief that AI will transform the part of financial services with the heaviest administrative burden and the greatest upside potential for automation.